**Troubleshooting: adding `cache_control` to tool results in the PHP SDK tool runner**

**Situation.** A PHP application uses the beta tool runner, which runs tools for Claude and appends their results to the conversation. Its search tool returns long documents, and large outputs of this kind are where prompt caching of tool results helps most, because they can be cached for subsequent API calls. The developer cannot find a callback that edits the result.

**Cause.** The PHP runner has no such callback for the `tool_result` block that it generates.

**Fix.** Assemble the block yourself and push it. Here `$searchDocuments` is the tool already passed to the runner.

```php
$runner = $client->beta->messages->toolRunner(
    maxTokens: 1024,
    messages: [
        ['role' => 'user', 'content' => 'Find reports about rainfall in Lisbon.'],
    ],
    model: Model::CLAUDE_OPUS_5_6,
    tools: [$searchDocuments],
);

foreach ($runner as $message) {
    $toolResults = [];
    foreach ($message->content as $block) {
        if ($block instanceof \Anthropic\Beta\Messages\BetaToolUseBlock) {
            $toolResults[] = [
                'type' => 'tool_result',
                'tool_use_id' => $block->id,
                'content' => $searchDocuments->run($block->input),
                'cache_control' => ['type' => 'ephemeral'],
            ];
        }
    }

    if ($toolResults !== []) {
        $runner->pushMessages(
            ['role' => 'assistant', 'content' => $message->content],
            ['role' => 'user', 'content' => $toolResults],
        );
    }
}
```

**If the workaround misbehaves, check these three points.**

1. Both messages are pushed. `pushMessages()` marks the runner's state as mutated, which turns off the automatic append for that turn, so your call supplies the assistant message as well as the user message holding the results.
2. The push is conditional. On a turn with no tool call, leave the state untouched so that the loop exits. The `$toolResults !== []` test does this.
3. Each result matches its call. Every `BetaToolUseBlock` in `$message->content` gets one entry, whose `tool_use_id` comes from `$block->id` and whose content comes from running the tool on `$block->input`.